A product manager at a software company compares two internal AI agents and finds that one can read the whole shared drive while the other sees a single folder. Both teams used the same security tools. When she asks who answers for a mistake, she gets two different replies.

Anthropic's "Zero Trust for AI agents" guide explains how this happens: "Technical controls only enforce what governance defines." Governance here means the policies that determine when and how an organization uses AI. Without clear policies, the guide argues, teams make inconsistent decisions about what agents can do, what data they can access, and who is accountable when something goes wrong.

The guide's starting point is documented policies and incident response procedures. At its Foundation tier, these define acceptable AI use cases and prohibited activities and record who approves agent deployments.